**Removing a single version of a skill in the Claude API**

To remove one particular version of a skill through the Claude API, send a `DELETE` request whose path names the skill first and the version second. The skill's ID fills the `{skill_id}` segment after `/v1/skills/`, and the version's identifier fills the `{version}` segment after `/versions/`:

```
DELETE /v1/skills/{skill_id}/versions/{version}
```

This operation targets the one version named in the path. In the Claude API it is called Delete Skill Version.